**Q: Our shared agent has piled up a lot of skills. How can I tell which ones are dead weight?**

Anthropic's single-agent-loop-kit uses `/skill-doctor` for this in its upkeep step, as part of keeping the skill library healthy. The command shows two things for each skill: what it costs in context and how often it is used. The kit's advice is to remove the skills that nobody loads. Bear in mind that removing a skill changes what every task sees, so the kit has you include removals in the round's single gathered change and compare it with the last kept variant.